Learning six verbs is enough to name the IAM action for a top-level environment, vault or memory store call on Claude Platform on AWS. At the collection path (`/v1/environments`, `/v1/vaults`, `/v1/memory_stores`), `POST` creates and `GET` lists. At `/{id}`, `GET` gets, `POST` updates and `DELETE` deletes. `POST /{id}/archive` archives, under a permission separate from deletion. So `GET /v1/vaults` needs `ListVaults`, `DELETE /v1/vaults/{id}` needs `DeleteVault`, and `POST /v1/memory_stores/{id}/archive` needs `ArchiveMemoryStore`.